Bots and machine users are treated differently as pull request authors in Claude Approvals. A bot counts as a required approver without approving only in a `seats` set that includes it, on a pull request that it opened and whose latest commit it pushed. A machine user is an agent that works under a user account other than `claude`. It can count as a person does, and it can be the one person that a protected file needs, meaning a file that controls how pull requests are reviewed.